Teams with no written oncall policy do not have to start from a blank page. During setup they are offered a draft, built from a bundled template and placed in their own doc store, with each default labeled "(proposed)" so they can edit it. Its topics are escalation preference, cadences, deploy windows, how incidents are declared, and severity levels in the team's own words. Acceptance by the team comes first; the import step for standing instructions then makes it authoritative. The claude-tag-oncall Slack plugin calls this a starting policy doc.